**Conversation routing in Claude Desktop on third-party (3P)**

Claude Desktop on third-party (3P), when configured with Google Cloud's Agent Platform, Amazon Bedrock, or Microsoft Foundry, sends conversation content to one destination: the inference endpoint that the organization configured. What happens to the content after it arrives there is a separate question, and the answer depends on the provider. Microsoft Foundry is the case to watch, because the Claude models behind a Foundry endpoint run in an Anthropic-operated service, so conversation content still reaches Anthropic-operated infrastructure.